A mid-conversation system message, appended to the history with `role: "system"`, changes instructions on the Claude API without breaking preserved thinking, because nothing before the existing thinking blocks is edited. It suits per-model instructions, which should say that they replace the last model's, and any other change needed partway through. Tool loops are the exception: Claude Sonnet 5.5 can ignore such messages there. A route that switches models inside a tool loop puts every model's instructions, each labeled, in the shared `system` prompt.